# Questions admins ask about surveys in Claude Enterprise

**Will a survey break into someone's work?**
No. An in-product survey never interrupts a task that is running. Claude Cowork shows it as a card between tasks, and chat shows it after a reply.

**How many times does a member see it?**
Once. The admin decides whether it goes to all members or to particular groups, whether it runs in Cowork, chat or both, and on which dates it starts and ends.

**Can I build the target group by script?**
The Admin API's user-management endpoints, in beta for Enterprise organizations, can create groups and add or remove members, and they can also read your custom roles. The survey itself is created at Analytics > Surveys > New survey.

**Do I have to wait for the end date to see answers?**
Results update during the survey. The console shows the response rate, a breakdown by surface and group, bar charts for multiple-choice questions and a feed of written answers with a group filter. Each survey can be exported to CSV.

**Are responses anonymous?**
They are not. The export includes the email of every respondent.

**Who receives them?**
The organization's admins do. Anthropic accesses responses only as far as running the service requires. Regulated data such as PHI should be kept out of them.

**Who can see results, and can every organization run surveys?**
Primary Owners, Owners, Admins and custom roles that have Analytics view access can both create surveys and view results. Organizations using customer-managed encryption keys (CMEK) don't have surveys yet.